**Resend, or correct the ID?**

The age of the project decides what to do when a project tags call (Claude Admin API, beta) can't find its target. If the project was created moments ago, the failure may be brief, and resending is up to the caller since the SDK won't do it. For every other project, don't retry. Verify the ID, and do the same for a tag key that isn't found. The status in all of these cases is `404`.